A platform engineer has been told to expose the company's ticket system to Claude through an open standard rather than one-off glue code, and he needs to learn both the serving side and the calling side. The "Model Context Protocol" module of the Claude Academy course "Building with the Claude API" teaches MCP, the abbreviation of that name. After Introducing MCP, its lessons run through MCP clients, Project setup, Defining tools with MCP, The server inspector and Implementing a client. Resources come next, with Defining resources and Accessing resources, and then prompts, with Defining prompts and Prompts in the client. The three defining lessons and the server inspector concern what he will offer, and the client lessons concern using it. He can confirm his understanding with the Quiz on Model Context Protocol.